Crawling a large storefront, an accessibility-audit agent fetches hundreds of pages through tool calls, and old results are cleared along the way to keep the conversation manageable. Since the move from Claude Sonnet 5.5 to Claude Sonnet 5.6, findings from the earliest pages are missing from the final report, and no request has failed.

The clearing comes from context editing, a beta feature that can remove old tool results from a conversation. The two models experience it differently. Claude Sonnet 5.5 receives a warning before results are cleared. Claude Sonnet 5.6 receives none, so an agent that counted on that warning as its cue to take notes no longer gets the cue.

The developer needs to check that the agent on Claude Sonnet 5.6 saves the results it needs in time, for example by recording each page's findings right after fetching it.